**`token_lifetime_seconds`: guaranteed duration or maximum?**

It's a maximum, and one of two. The setting lives on a federation rule in Workload Identity Federation, the feature that exchanges your identity provider's JWT for a short-lived Anthropic access token. Its default is 3,600 seconds, although the Claude Console's **Connect workload** wizard prefills 600. The minted token lives for the lesser of that value and twice the remaining lifetime of the JWT you presented, so a JWT close to expiry yields a shorter-lived token than the rule allows. A floor applies as well: the lifetime is never less than 60 seconds. With a rule at 3,600 seconds and a JWT that has 15 minutes left, the token lasts 1,800 seconds.